**Claude Tag support in the Anthropic C# SDK, 13.3.0 to 13.9.0**

Claude Tag endpoints for Claude Enterprise organizations entered the Anthropic C# SDK in version 13.3.0 (2026-10-23). Version 13.8.0 (2026-11-10) added Claude Tag metrics to the analytics summaries and users reports, and added `reply_mode` to Claude Tag Slack channel settings. Version 13.9.0 (2026-11-16) followed with Update Bundle, which sets the instructions of a Claude Tag Bundle, and began returning instructions on Bundle.